Where do the credentials go when an agent built with Claude Managed Agents uses an authenticated Model Context Protocol (MCP) server? They do not go on the agent. Its definition carries the declaration of the MCP servers and stays free of secrets. Credentials arrive at the session level instead, and every session provides them by reference. In this arrangement, part of the MCP connector's beta support for Managed Agents, the thing that a session points to is a vault.